Fallback credit does not come with a refusal in Claude Message Batches, the feature that processes many Messages API requests asynchronously. A batch result with the stop reason `refusal` includes no credit token. The consequence appears when that request is resent to another model: if the request uses a prompt cache, the retry pays to write the cache again.